**The Griffin31 plugin for Claude: a briefing**

Griffin31 is a plugin listed in the Claude marketplace, at claude.com/marketplace/plugins/griffin31. Its listing states the purpose in one line: "Work a Griffin31 account: pick where to start, plan what to fix, remediate it in the Microsoft portals, and track the work in Griffin31 cases." That sentence names four stages of work. An engineer first chooses a starting point, then plans the fixes, then carries them out in Microsoft's portals, and keeps a record of the work in Griffin31 cases.

Three components come with the plugin. One is a connector, also called Griffin31, which connects to api.griffin31.ai. The other two are skills, meaning written instructions that tell Claude when and how to take on a particular kind of task. They are named get-started and remediate.

The get-started skill is the entry point. Its description directs Claude to begin there whenever the engineer greets Griffin or Griffin31, and it gives "hi", "hello" and "hey Griffin" as sample greetings. Starting work on a tenant is a second trigger for the same skill. In both cases the instruction is to use get-started before replying, so the skill comes ahead of the first answer that the engineer receives. According to the listing, get-started opens the Griffin31 account and "gets to fixing fast."

The marketplace page carries an "Add to Claude" link, which opens in a new tab.